Each Monday a sports-analytics service sends a fresh spreadsheet of match statistics to Claude Platform, and last season's spreadsheets are piling up. The developer wants a weekly job that adds the new one, checks what is stored and removes what is stale.

Three endpoints of the Claude Files API cover the job:

```http
POST   /v1/files
GET    /v1/files
DELETE /v1/files/{file_id}
```

The first is UploadFile, which uploads a file. The second, ListFiles, uses the same path with `GET` and lists files. DeleteFile is the third, and it takes the file's ID in the path.

The Files API is out of beta, so the job sends no `anthropic-beta` header. Every request still needs an `anthropic-version` header, for example `2026-10-21`, and an API key, passed in `x-api-key` or as `Authorization: Bearer <key>`.